**Questions developers ask about Claude's side panel for MCP Apps**

*What is the side panel?*
It is a display placement that keeps an MCP App open beside the conversation on web and desktop. Users go on chatting and see the app update as they do. Not every organization or conversation has it.

*What kind of app benefits from it?*
Apps whose content evolves with the chat: an editor or preview that changes as the conversation goes on, a set of results the user consults while asking follow-ups, or a document, board, or map that the user and Claude work on together.

*How wide is it?*
It starts at about half the chat area's width by default. Users can shrink it to about 320px.

*How do users leave it?*
Icon buttons along the top of the panel move them on to full screen or back to the conversation.

*Can my app tell that it is in the panel from the display mode?*
No. The app reads `fullscreen` in the panel, the same value it reads in full screen. Base the layout on the size of the container.

*Who provides the buttons for expanding and closing?*
Your app provides its own fullscreen button, and in full screen a close button appears in the native header bar. Where the side panel is available, Claude on web and desktop additionally shows an expand button of its own above any inline app that supports `fullscreen`.